Mei leads content for a language-learning app. She knows competitors cover subjects her blog misses, but she needs to staff the work: which pieces take an hour, and which take days?

Anthropic's marketing plugin (anthropics/knowledge-work-plugins) includes a `/seo-audit` skill whose content gap recommendations answer that. A content gap is something missing from a site's content strategy, such as a topic competitors rank for. For each gap, Claude gives five items: the topic or keyword to target; why it matters, in terms of search demand, competitor coverage and funnel stage; a recommended format, such as a blog post, landing page, guide or comparison page; a priority of high, medium or low; and an estimated effort.

Effort comes in three sizes: quick win (1-2 hours), moderate (half day) or substantial (multi-day). Mei runs `/seo-audit` with the "Content gap analysis" audit type and assigns writers from the results.